**Decision guide: who handles a question about skills in MCP?**

Agent skills are structured instructions for agent workflows. The Skills Over MCP Working Group handles them in the Model Context Protocol (MCP), but several neighboring topics are shared with other groups or owned elsewhere.

| Topic | Where it sits |
| - | - |
| Skills discovery and distribution | Coordinated with the Registry WG |
| A decision about the registry schema | Owned by the Registry WG |
| Skill activation, or how agents consume server metadata | Coordinated with the Agents IG |
| Progressive disclosure patterns | Coordinated with the Progressive Disclosure WG |
| Skill content format, or well-known URI discovery | Coordinated with the external Agent Skills spec at agentskills.io |
| Installable plugins or bundles | Out of scope, part of a broader packaging effort |

**If the request would change the registry schema**, the Skills Over MCP Working Group can contribute requirements and coordinate on the change, but it cannot decide. Schema ownership belongs to the Registry WG.

**If the request concerns an outside project**, the group's coordination reaches beyond MCP's own groups. Besides the Agent Skills spec, its external partners include FastMCP and PydanticAI.

**If the request is to ship skills, servers, subagents, and configuration as one installable artifact**, it falls outside this group. Use cases have surfaced the need for such bundles, yet plugin and bundle packaging belongs to a broader packaging effort.